**Questions and answers on Sudheer Anne's webinar about AI and engineering leadership**

*What is the webinar called, and when is it dated?*
Its title is "AI as an Engineering Leadership Multiplier." The listing on claude.com gives the date as Oct 8, 2026, from 12:00 to 1:00 PM PT.

*Who is the speaker?*
Sudheer Anne is the featured speaker, with the title Head of Engineering, Capital at Stripe.

*Does the session represent Anthropic's position?*
No. It is part of the Guest Lecture: Leadership in Engineering series, and the views expressed are the speakers' own, not Anthropic's.

*Why does it address leaders rather than individual contributors?*
The description argues that talk about AI in engineering mostly centers on changes to the IC (individual contributor) role, while the leadership role is also adapting. In its account, leaders have the same finite time as before, yet they are expected to take in more context, reach higher-quality decisions, remain hands-on, and create clarity across a surface area that is growing.

*What does it cover about handling context?*
One topic is using AI to synthesize complex context quickly, whether technical, organizational, or business, into the key decisions, risks, and open questions that need attention.

*What does it cover about decisions?*
Another topic is raising decision quality with AI as a thought partner. The three named uses are pressure-testing decisions, challenging assumptions, and surfacing alternatives.

*Does it deal with recurring work?*
Yes. Attendees are to learn to identify recurring leadership tasks that can be turned into repeatable AI-assisted workflows that compound over time.